**Q: What is the email-agent demo's UI state system trying to achieve? I want to see whether its goals match my project.**

The UI State and Components Specification for the email-agent demo (anthropics/claude-agent-sdk-demos) lists six design goals:

1. Separation of concerns: actions and listeners manipulate data, and components handle presentation.
2. Persistence: UI state survives across sessions.
3. Reusability: several components can render the same state differently.
4. Real-time updates: state changes propagate to all connected clients immediately.
5. Type safety: TypeScript is fully supported, with generics for state typing and with schemas.
6. Extensibility: users can easily create custom state types and components.

Here "UI state" means persistent, structured application data such as expenses or tasks, and "components" are the React components that show it in the chat interface.